**Porting note: adapting the Helm teardown of a Claude Enterprise MCP tunnel to Argo CD or `kubectl apply`**

The Kubernetes removal instructions for a Claude Enterprise MCP tunnel are written for Helm. Installs managed by Argo CD or `kubectl apply`, Kustomize included, use those instructions wherever their tool has none of its own. A few edits are needed.

The Helm version scales the tunnel's deployment to zero, waits up to 330 seconds for the gateway pods to be deleted, and then runs `helm uninstall mcp-tunnel -n mcp-tunnel`, joined to the wait with `&&`.

**Edit 1: drop the uninstall.** Both tools omit `helm uninstall` and the `&&` ahead of it:

```bash
kubectl -n mcp-tunnel scale deployment/mcp-tunnel --replicas=0
kubectl -n mcp-tunnel wait --for=delete pod --timeout=330s \
  -l app.kubernetes.io/instance=mcp-tunnel,app.kubernetes.io/component=gateway
```

A timeout is handled as on Helm: inspect `kubectl -n mcp-tunnel get pods` for a stuck pod, then retry.

**Edit 2: a step in front, Argo CD only.** Switch off automated sync before scaling down.

**Edit 3: a step behind.** Once the pods are gone, Argo CD users delete this install's Application. With `kubectl apply`, delete the resources in this install's manifests from the cluster.

**Edit 4: finalizers, Argo CD only.** During the final credential cleanup, an object may stay. Remove its `argocd.argoproj.io/hook-finalizer` finalizer, for example through `kubectl edit`.

One cleanup command carries over unchanged. If a failed setup Job or its pods remain, remove the Job and its objects:

```bash
kubectl delete job,sa,role,rolebinding,netpol -n mcp-tunnel \
  --field-selector metadata.name=mcp-tunnel-setup
```

All of these commands assume the install name `mcp-tunnel`. Put the install's own name in its place if it differs.